A recipe-publishing agent on Claude Managed Agents calls Notion's API with `curl`. Its developer runs `echo $NOTION_API_KEY` inside the sandbox, sees an unfamiliar string, and suspects his key was saved wrongly, although the Notion calls succeed.

This is how a vault `environment_variable` credential behaves. The sandbox holds only an opaque placeholder. The real value replaces it at egress, as the request leaves, and only on requests to that credential's allowed hosts:

```json
{
  "display_name": "Notion API key for sandbox",
  "auth": {
    "type": "environment_variable",
    "secret_name": "NOTION_API_KEY",
    "secret_value": "ntn_your-secret-here",
    "networking": {
      "type": "limited",
      "allowed_hosts": ["api.notion.com"]
    }
  }
}
```

Requests to `api.notion.com` receive the real key, and requests to other hosts do not. The client must send the secret verbatim, in a header or the body. This credential type is not yet supported on self-hosted sandboxes.